An associate at an investment bank wants to run a due-diligence tutorial so that his results can be set beside the published ones, and he has to pick which set of documents to download. The knowledge-wiki quickstart in anthropics/claude-quickstarts groups its documents into tiers, and the default tier, `core`, is the one for him. It holds 8 filings: annual reports, proxies, a 10-Q and the deal's 8-Ks, about 2.8 MB of text in all. The demo questions and the measured comparison are written for `core`, and it is the only tier with a recorded run. He fetches it with:

```bash
python3 fetch_data_room.py --tier=core
```

Afterwards `data_room/docs/` should contain 8 `.txt` files, one per document.